Code particular to a single toolset family in the Anthropic SDK for TypeScript goes into that family's own class or options type. If a pull request instead puts a family-specific branch, or an option read by just one family, into `src/lib/internal/toolsets/core.ts`, a reviewer following the anthropic-sdk-typescript repository's REVIEW.md raises it as an Important finding.